A team lead in an insurer's finance department has approval to try an AI agent, but she is stuck on the basics: which task it should take first, what it needs to be connected to, and at what point a person should take over again.

Those three questions match one part of Anthropic's on-demand webinar "Claude for Financial Services: Putting agents to work". The session teaches how to scope an agent to a specific role on a team. It breaks this into choosing the first workflow, connecting the right tools and data, and setting where the agent hands work back to the person. The webinar is a practitioner's session on Claude capabilities for financial services, so the scoping guidance is framed around that industry's work. She can watch it on claude.com before defining the agent's role.